**`bypassPermissions` and unlisted tools**

In `bypassPermissions` mode, a permission mode of the Claude Agent SDK, Claude Code approves most calls to tools that aren't in `allowed_tools` as well as those that are. Shell commands and file edits are examples. The allow list therefore doesn't restrict the agent in this mode. Blocking specific tools requires `disallowed_tools` in Python or `disallowedTools` in TypeScript:

```typescript
const options = {
  permissionMode: "bypassPermissions" as const,
  disallowedTools: ["Bash"]
};
```